An OpenShell policy can confine only what runs inside the sandbox, and some Claude Managed Agents tools run elsewhere. Fetching and searching the web, as well as calls to MCP servers, happen on Anthropic's side, so no rule in `policy.yaml` governs them. The NVIDIA OpenShell quickstart in `anthropics/claude-quickstarts` deals with this gap for the web tools in its agent file instead of in the policy: that file turns off both `web_fetch` and `web_search`.